**Cleanup that stops one item short**

A contract ends, so a platform on Claude Platform archives the customer's workspace and deletes their user profile. It then tries to remove Anthropic's record of the encryption key that the customer supplied for Enterprise Frontier Safeguards (EFS), and it can't. Neither earlier action unlocks that deletion. The record has been beyond the platform's power to delete since the key was attached to the customer-linked workspace, because attaching a key is a permanent action.